Searching her server's startup command for a model option, the developer of a vineyard harvest planner finds none. She wants her agent to use `claude-opus-5-6` and suspects that running its tools on her own machine limits her choices.

It doesn't. Self-hosted sandboxes in Claude Managed Agents (beta) support every Claude model available in Managed Agents, among them `claude-fable-5-2`, `claude-mythos-5-2`, `claude-opus-5-6`, `claude-sonnet-5-6`, `claude-haiku-5-5` and `claude-haiku-4-5-20251001`. The model is configured on the agent. The `self_hosted` environment, which is the work queue that her server's worker process serves, is the wrong place to look for it. A session brings the two together, as in this Python SDK call:

```python
session = client.beta.sessions.create(
    agent=agent_id,
    environment_id=environment_id,
)
```

To get `claude-opus-5-6`, she sets that model on the agent identified by `agent_id`.